"Can I skip this field today and come back to it?" asks the engineer configuring a theme park's internal ride-inspection summarizer. She wants the cases that Anthropic sends for review to land in the company bucket eventually, but the team isn't ready to read them there.

The workspace uses Enterprise Frontier Safeguards (EFS), in beta on Claude Platform, and the field is **Safety Case and Transcript storage**. It sets where Anthropic sends Transcripts and Safety Cases for your team to read. The setting is optional, and she can select the bucket during setup or later.

Skipping it has a consequence. While the setting stays at **Not copied to your storage**, the team gets Safety Cases only if the organization has access to the Safety Cases API. Anthropic Human Review is always off under EFS, so the park is responsible for reviewing those cases and needs one of the two routes.